Ski-trip planners need this week's lift openings, so the developer of a C# travel app has been scraping pages and pasting them into Claude's prompt. The app also has a second deployment that runs on Vertex.

Web search in the Claude API C# SDK replaces the scraper. It is non-beta and goes through `client.Messages.*`, but the class depends on the model and the platform.

For Claude 4.6 and later models, Fable and Mythos included, there is a variant with dynamic filtering:

```csharp
Tools = [new ToolUnion(new WebSearchTool20260318())],
```

For older models, for Vertex, and for Foundry deployments hosted on Azure, the earlier class is used instead:

```csharp
Tools = [new ToolUnion(new WebSearchTool20250305())],
```

The travel app therefore declares `WebSearchTool20260318` in its main deployment when the model is Claude 4.6 or later, and `WebSearchTool20250305` in the Vertex deployment.